# Decision guide: research the law, apply the playbook, or demand specifics?

The dpa-review skill in the privacy-legal plugin of Anthropic's claude-for-legal repository does not answer every problem clause in a Data Processing Agreement (DPA) the same way. The playbook mentioned below is the team's own set of DPA positions, and a regulatory floor is the legal minimum that any DPA has to clear.

**Is the issue breach notification?** Research is required in either role. As processor, the company may face an aggressive window, which the skill warns often demands notice before anyone on the processor's side knows what happened. Claude is to find the floor for each applicable regime, cite primary sources and compare it with the playbook. As controller facing a vendor DPA with no timeline, Claude is to research the applicable floor and require the playbook position.

**Does the vendor DPA lack an international transfer mechanism?** The skill calls for research into the mechanism currently operative for that corridor, covering the origin and destination jurisdictions, the regime, any adequacy decision and any supplementary measures. Primary sources must be cited and verified as current.

**Is processor liability uncapped, or residency fixed to one country or data center?** These go to the playbook. Uncapped liability is a "bet-the-company" risk met with the position on liability for data. Hard residency may not fit the processor's architecture, so Claude is to apply the data location position and confirm what the company can really commit to.

**Does the vendor make no deletion commitment?** Require the playbook position on deletion, with certification on request.

**Does the vendor promise only "industry standard security"?** The skill says the phrase means nothing. It requires an annex of specific controls or a named standard such as SOC 2 or ISO 27001.